**I added our inspection proxy's root cert to my own Windows account's certificates. That should be enough for Claude Desktop, right?**

No, a user's own store is the wrong place. When a proxy performs TLS interception, it presents its own certificate authority, and Claude Desktop on 3P (third-party inference) trusts the operating system's certificate store. On Windows, two steps are needed:

1. Install that authority's root certificate in the computer's (Local Machine) **Trusted Root Certification Authorities** store.
2. Exit Claude from the system tray and open it again.

The certificate to install is the root certificate of the authority your proxy presents, and the restart goes through the system tray's exit.